Setting `allow_package_managers` to `true` in a `limited` Claude Managed Agents (beta) environment opens the package manager hosts to code in the sandbox. That group is broad: it covers every repository and path on `github.com`, `gitlab.com`, and `bitbucket.org`. Anyone can publish content on those sites, and sandbox code can upload files to them. Keep the value `false` unless the environment's `packages` setting lists packages. Java and PHP spell the name `allowPackageManagers`, while C# and Go spell it `AllowPackageManagers`.